Rafael is writing automated tests for a service that removes Claude projects at a retail company. He doesn't want the tests to destroy real projects, so he needs a mock reply that looks like a real success. His first guess was an empty body.

The Delete project endpoint of Anthropic's Compliance API, `DELETE /v1/compliance/apps/projects/{project_id}`, answers a successful call with HTTP 200 and a JSON body of this form:

```json
{
  "id": "id",
  "claude_project_id": "claude_project_id",
  "type": "claude_project_deleted"
}
```

In that body, `claude_project_id` is the ID of the deleted project, `id` is a deprecated field with the same value, and `type` is an optional constant that confirms deletion. Rafael builds his mock to return status 200 with these three fields. He adds a second mock that returns 409, the status sent when the project still has attached chats.